A Model Context Protocol client handles a deliberate server disconnect and a network failure alike: in both cases it tries to reconnect to the server-sent events (SSE) stream. That reconnection is what turns a server-side disconnect on the Streamable HTTP transport into polling. The behavior is laid out in SEP-1699, "Support SSE polling via server-side disconnect", created on 2025-10-22. Since that Final proposal omits later protocol changes, the current MCP specification is the place to confirm present rules.